Read and Write Apple Notes and Read and Send iMessages are two extensions that a user installs in Claude for Desktop on a Mac. Once they are added, Claude can search the user's notes and messages. One use is recovering forgotten gift hints, such as the time a mother mentioned wanting a specific bird feeder or a son texted about a new album he loves.